**Q: I'm new to this. Claude Opus 5.6 couldn't produce output that fit my schema. Should I just try again, or will the same thing happen?**

One more try is reasonable. On Claude Opus 5.6 and Claude Sonnet 5.6, the Claude API reports `stop_reason: "schema_enforcement_failed"` when structured output never matches your JSON schema, and sending the request again can succeed. If you are working on a message thread, resend it as a new thread. Be aware that server tools in the request can run again on the retry.

A second failure is the signal to compare your prompt with your schema and check that both ask for the same keys and values. For example, a prompt might ask for a `price` field while the schema defines only `cost`.